**Q: Plan: swap our agent from `claude-opus-4-8` to `claude-sonnet-5` so we stop paying for mid-loop reasoning on each follow-up request. Will that work?**

It won't remove that charge. Within one tool-loop turn on the Claude API, every model keeps the thinking from the turn's earlier requests in its context, and that thinking is billed as input. `claude-opus-4-8` and `claude-sonnet-5` behave the same on this point, as does any other model you might pick. Stripping the blocks yourself is a poor workaround: removing all of them costs Claude the reasoning that led to the tool call, and removing some blocks of a run returns a 400 error. To give Claude a target for the whole turn, use a task budget.